**Plugin marketplace install failed in Claude Code. Quickest way to see why?**

Run this in your session:

```
/plugin errors
```

Claude Code 2.1.361 (January 6, 2027) added `/plugin errors` to open the Errors tab directly, so you land on the error list with one command. The same addition covers one specific cause of a failed install: when git can't sign in to install a plugin marketplace, Claude Code gives advice to sign in and restart. If that is the message you find, do both steps in order, signing in first and restarting afterward. The command arrived in 2.1.361, and `claude --version` tells you which version you have installed.